Claude Opus 5.5, Claude Opus 5 and Claude Opus 4.8 have no platform gaps for the browser and computer use SDK toolsets. Wherever these Python and TypeScript classes for browser and desktop agents are offered, all three models work with them in beta through the Messages API. That includes the platforms with shorter model lists, namely Amazon Bedrock, Claude Platform on AWS and Microsoft Foundry (hosted on Azure), along with the Claude API, both Google Cloud offerings and Microsoft Foundry (hosted on Anthropic).